Escalation-flagger, a skill in Anthropic's commercial-legal plugin (anthropics/claude-for-legal), characterizes each contract issue as one of four types. A dollar threshold issue means the contract value exceeds someone's approval authority. A term deviation is a term outside the playbook fallbacks, which someone more senior must decide whether to accept. An automatic trigger means one of the always-escalate items is present. A business decision is not a legal call, so it needs the business owner and not legal leadership.